`inputSchema` is the JSON Schema that describes the arguments of a Model Context Protocol (MCP) tool. In the TypeScript SDK reference implementation of proposal SEP-2106 (created 2026-01-06, now Final), it retains `type: "object"`, because tool arguments are objects, but it allows any additional JSON Schema properties. That includes composition keywords such as `oneOf` and `anyOf`, which combine several subschemas. Before the proposal, only `type`, `properties` and `required` were allowed. Clients written against that older format may fail to validate an `inputSchema` that contains keywords beyond those three.